**Q: I run Claude Code unattended with `CLAUDE_CODE_RETRY_WATCHDOG`. If my usage limit is lifted early, can the run pick up on that before the scheduled reset?**

Yes, with a second variable: `CLAUDE_CODE_RETRY_WATCHDOG_USAGE_LIMIT_RECHECK_MS`. Claude Code 2.1.305, released October 20, 2026, added it so that unattended retry mode, the mode that `CLAUDE_CODE_RETRY_WATCHDOG` refers to, notices a usage limit that was lifted before its reset. The new variable belongs to unattended retry mode, so use it together with the watchdog variable you already have. It arrived in 2.1.305, and `claude --version` tells you whether the machine running the unattended job has that release or a later one.